Projects is a Claude feature that lets a user upload relevant context and set instructions that Claude follows in each chat within the project. It works for any recurring workflow in which Claude should apply consistent standards, follow specific approaches, or remember important context. Reviewing contracts is one such workflow, since the same criteria come up with each new agreement.